"Whose request is this, ours or the florist's?" A developer of a product-description tool for flower shops asks this while tracing a call that was sent with a shop's own credential.

Under Linked billing, a Claude Platform beta in which customers pay for Claude usage through their own Claude organization, a request that uses a customer's own OAuth access token counts as the app's operator service account. That is the non-human account in the developer's organization that is allowed to bill linked customers. The token can bill only the florist it belongs to, and the request runs in the app's default workspace, which is a workspace of the developer's organization.

There is a second way to bill. The operator service account can call the Claude API with its own credential and name the florist's user profile.